Having Claude run code it has written calls for code execution. Drawing answers from trusted sites calls for web search, and automating desktop software that offers no API calls for computer use. Anthropic provides all three tools, and Claude Academy devotes a lesson to each in its course "Tool use with the Messages API", grouped under the heading "Tools Anthropic provides".